Step 4, Rebalance Prep, of the portfolio-rebalance-review skill in Anthropic's Claude for Financial Advisors plugin identifies the tax-aware adjustments that would bring a household back to target. It carries a warning: "Don't rebalance for rebalancing's sake". Drift within bands is fine, and tax costs can exceed the benefit, so where the case is close Claude shows the breakeven. Before any sell appears in the plan, Claude checks pending cash flows, meaning contributions, withdrawals and RMDs (required minimum distributions).